**Q: A supplier's bid doesn't mention one of our quality clauses at all. Doesn't silence count as acceptance in the supplier-quote-request skill?**

No. Claude for Manufacturing's `supplier-quote-request` skill treats a clause that a bid is silent on as *not stated*, which means neither accepted nor refused. An explicit exception is a different case: when a bid takes exception to a clause, that clause stays open until the buyer accepts the exception. Both cases have the same effect on status. The bid remains *provisional* rather than *ready for buyer review*, because readiness requires every mandated clause and the spec to be accepted as written.